Chat and Cowork unified, the new unified Claude experience on Enterprise plans, is adopted differently depending on the organization's current setup. A Chat-only organization turns it on directly, without separately enabling Cowork or Cowork in the cloud. An organization with Cowork only, or with Cowork and Cowork in the cloud, turns on the Chat capability first and then Chat and Cowork unified. One with Chat and Cowork checks Cloud code execution and file creation before turning it on. In every case, Cloud code execution and file creation must be on.